**Why was my customer's approval refused with `user_profile_already_linked`?**

A second team at a customer tried to link our app. We'd made them their own profile, and the first team linked fine last week.

**Answer:** The person approving selected a Claude organization that is already linked to a different one of your user profiles, likely the first team's profile. A user profile is a record in your organization that stands for a customer. In Linked billing (beta on the Claude API), an organization can link to only one of your profiles within an app, so the approval is refused with `user_profile_already_linked`. When several teams share a single Claude organization, use one profile for all of those teams.